Before a signature can be placed on a PDF with Anthropic's PDF Viewer plugin, an image of it is needed. Claude is therefore directed to request, as its first step, the local path of a PNG or JPG file showing the user's signature or initials. A user who lacks one should be advised to make the image and store it at a known path. These instructions form step one of the `/pdf-viewer:sign` command in the anthropics/knowledge-work-plugins repository.